# How to Lint Domain Entries in Python Before Calling Claude's Web Tools

The Claude API's web-accessing server tools, such as web search and web fetch, take `allowed_domains` or `blocked_domains` on the tool object to control which sites Claude reaches. The API rejects invalid domain formats at request time with a 400 `invalid_request_error`. A small local check catches mistakes sooner.

```python
def lint(tool):
    problems = []
    if "allowed_domains" in tool and "blocked_domains" in tool:
        problems.append("use one list, not both")
    entries = tool.get("allowed_domains", []) + tool.get("blocked_domains", [])
    for entry in entries:
        if entry.startswith(("http://", "https://")):
            problems.append(f"{entry}: remove the scheme")
        elif "*" in entry.split("/")[0]:
            problems.append(f"{entry}: wildcard in the domain")
        if not entry.isascii():
            problems.append(f"{entry}: non-ASCII character")
    return problems

print(lint({
    "type": "web_search_20250305",
    "name": "web_search",
    "allowed_domains": ["example.com", "docs.python.org"],
}))  # []
```

**One list.** A request can use either field, but not the two together. The function inspects one tool, so check the request's other tools as well.

**Scheme.** Entries are written as `example.com`, with no HTTP or HTTPS prefix.

**Wildcard.** A `*` belongs only in the path after the domain. The entries `example.com/*` and `example.com/*/articles` are valid, while `ex*.com` and `*.example.com` are not. Replace `*.example.com` with `example.com`, which already includes subdomains such as `docs.example.com`.

**ASCII.** Unicode look-alikes, known as homographs, can bypass the filters. A Cyrillic `а` makes `аmazon.com` a different domain from `amazon.com` with no visible change, so run the check over existing lists as well as new ones.

The function cannot judge scope. A lone `docs.example.com` passes, yet it returns results from that subdomain only, leaving out `example.com` and `api.example.com`.